**Q: Two small things as a longtime Vim user with a light-background terminal: can Claude Code switch between light and dark, and can I get Vim keys?**

Both settings live under one command in Claude Code:

```
/config
```

Running `/config` lets you set light or dark mode, so choose light mode to suit your background. For Vim keybindings, open `/config` → Editor mode and enable them there.

Two similar-sounding commands do different jobs. `/color` changes the prompt input color, which helps tell sessions apart, and `/keybindings` remaps any key. For light or dark mode and for Vim keybindings, `/config` is the place to go.